To keep an agent's MCP calls working while you introduce signed tokens, coordinate with whoever runs the MCP server or gateway before changing the agent. A self-hosted Claude Managed Agents agent that sends tokens to a receiver not yet set up for them can see its calls fail. The safe sequence for agent identity is therefore the receiver's acceptance of that agent's tokens, followed by the agent's sending of them.